When a quarterly campaign ended, Mei shelved its workspace in Claude and assumed that this also cleared out the dozen colleagues she had invited. Two of them have since changed roles and have no reason to be on it when the campaign restarts.

Archiving a Claude project does not reset its sharing permissions or remove members. All members, permission levels and project knowledge are preserved, and unarchiving restores everything exactly as it was. That saves Mei from re-inviting the other ten, but it also means that the two colleagues are still members.

To revoke someone's access, she must remove them in the project's sharing settings. As the project's creator on a Team plan, she clicks each person's current role in the sharing menu and selects "Remove access."